A youth soccer coach wants a strong alert when a game is cancelled and a milder one when the league posts its monthly update. She needs a way to mark how important each alert is.

In Anthropic's Email Agent Demo, a listener (a TypeScript file that reacts to email events) receives a `ListenerContext`, and that context sends notifications with `context.notify(message, { priority })`. The priority is one of `"high"`, `"normal"` or `"low"`.

```typescript
await context.notify(`Game change: ${email.subject}`, { priority: "high" });

await context.notify(`League update: ${email.subject}`, { priority: "low" });
```

The first argument is the message text, and the second is an options object holding the priority. The demo's listener-creator skill also advises notifying only when something is truly important.